**Q: NodeLocal DNSCache is on in our cluster. Could that be why no sandboxes start after upgrading self-hosted Claude Managed Agents from 0.16.0 to 0.20.0?**

Yes, if `egress.mode` is set to `closed` or `gateway`. For Kubernetes deployments upgrading from 0.16.0 or earlier with either mode, sandboxes don't start when they can reach node-level DNS, and NodeLocal DNSCache is an example of that. They also don't start when they can reach the internet over IPv6.

Run the startup checks yourself and close any open route that they find. Look at both paths, since fixing the DNS route won't help while an IPv6 route to the internet is still open.